**Code review question: a pull request adds `top_p` to our Claude Sonnet 5 calls. Harmless if the model just ignores it?**

Claude Sonnet 5 does not ignore it. A request that sets `top_p` comes back with a 400 error, so merging that change would break every call it touches.

Three parameters are affected on this model: `temperature`, `top_p`, and `top_k`. Setting any one of them is enough to trigger the 400, so swapping `top_p` for one of the other two will not rescue the pull request. Ask the author to drop the field from requests to `claude-sonnet-5` altogether. While you are in the file, look for shared defaults or helper functions that might add any of the three before the request is sent.